**Do I have to create a service account key to sign Claude Code in to Google Cloud's Agent Platform?**

A service account key file is only one of three options. When you run the Claude Code login wizard for Agent Platform (formerly Vertex AI, and still labeled **Google Vertex AI** at the login prompt), it asks how you authenticate to Google Cloud. You can choose:

* Application Default Credentials from `gcloud`, the Google Cloud SDK
* a service account key file
* credentials that are already in your environment

If you later want a different method, run `/setup-vertex` after signing in. That command reopens the wizard, where you can change your credentials.